# One session, event by event: a Zoom Video SDK for Web timeline

This timeline follows an imagined session through the example handlers in the event-handling guide of the Zoom plugin, a partner-built Claude plugin.

**1. The app connects.** The `connection-change` event, which the guide marks as required, arrives with a payload of `state` and `reason`. The state is 'Connected', and the handler logs the success.

**2. A remote participant turns on video.** The guide marks `peer-video-state-change` as critical. Its payload is `{ action, userId }`, and here `action` is 'Start'. The handler runs `await stream.attachVideo(userId, VideoQuality.Video_360P)` and appends the returned element to the DOM.

**3. The connection is lost.** `connection-change` fires with 'Reconnecting', and the app shows a reconnecting UI.

**4. The participant turns video off.** This time `action` is 'Stop', so the handler calls `await stream.detachVideo(userId)` and empties that participant's container.

**5. A participant leaves.** The `user-removed` handler removes the person's UI and cleans up their video as well, with `stream.detachVideo(user.userId).catch(() => {})`.

**6. The session ends.** The state becomes 'Closed', and the handler calls `handleDisconnect(reason)`, which runs cleanup and shows a disconnect message containing the reason:

```javascript
function handleDisconnect(reason) {
  // Reasons: 'ended by host', 'kicked by host', 'session ended', etc.
  cleanup();
  showDisconnectMessage(reason);
}
```

The fourth connection state, 'Fail', did not occur in this session. When it does occur, the guide's example logs an error with `console.error('Connection failed', reason)`.